**Q: I gave my Claude Code mod's `Input` four rows and expected Enter to add a line, like in a text editor. It submits instead! How do people get a line break?**

That's the intended behavior. In the terminal, Enter still submits an `Input` even when `rows` is 2 or more. To start a new line, the user has two options: type a backslash and then press Enter, or press Shift+Enter where the terminal emulator supports it. These are the same keys that start a new line in the Claude Code prompt, so users can carry that habit over. Since Shift+Enter depends on the emulator, backslash followed by Enter is the one to suggest when Shift+Enter doesn't work. Multi-line fields need Claude Code v2.1.301 or later; on earlier versions the field holds one line.